Halfway through setting up a new engagement, a first-year lawyer is asked how confidential the work is and does not know what answers are accepted. She is in the intake interview of the matter-workspace skill, which belongs to the employment-legal plugin in Anthropic's claude-for-legal repository and starts with `/employment-legal:matter-workspace new <slug>`. The confidentiality question has three levels: standard, heightened and clean-team. The skill attaches one effect to the middle option, namely that heightened prompts extra care in cross-matter settings, meaning settings that involve more than one client matter. Whichever level she picks is written into the matter's `matter.md` file, whose template has this line:

```markdown
**Confidentiality:** [standard / heightened / clean-team]
```

Confidentiality level is one of seven intake items, asked after matter type and before key facts.